**Does Anthropic mandate a child safety vendor or design?**

Choosing a vendor or program for child safety is left to the developer, since Anthropic mandates none in particular for products built on its API. No one design suits every case either. What works varies with jurisdiction, with the kind of platform and how big it is, and with the places where users can generate content, submit it or otherwise engage. Appropriate safeguards are still the developer's responsibility. This position comes from Anthropic's child safety guidance for developers.